**Reference: reason codes for removed thinking blocks (Claude Messages API, beta)**

Under preserved thinking, the signature on a `thinking` block records the conversation and the model that produced it. The feature covers Claude Fable 5.2, Claude Mythos 5.2, Claude Fable 5.1, Claude Mythos 5.1, Opus 5.5+, Sonnet 5.5+ and Claude Haiku 5.5. When the API removes a replayed block from a request that sent the `thinking-binding-controls-2026-08-01` beta header, the response lists the block in `input_transformations`:

```json
{"type": "thinking_dropped", "path": "messages.7.content.0", "reason": "prefix_binding_mismatch"}
```

**`path`** indexes the `messages` array as you sent it. Here it points to the first content block of the message at index 7.

**`reason`** has three known values.

| Value | Meaning | What it says about your code |
|---|---|---|
| `prefix_binding_mismatch` | The conversation history changed between requests. | An earlier part of the request was edited, and you need to find the edit. |
| `model_binding_mismatch` | The conversation switched to a model that cannot read the block. | It is not a bug in your code. |
| `organization_binding_mismatch` | Another account sent a block from Claude Fable 5.2, Claude Mythos 5.2, Opus 5.6, Sonnet 5.5+ or Claude Haiku 5.5. | The cause is the sending account. |

**Billing.** You pay nothing for a dropped block, and this holds for every reason value.

**Unknown values.** The table is not closed, because later checks add values. Application code should pass over any entry whose `type` or `reason` it does not recognize and should not fail on it. Anthropic's replay script for measuring drops, `drop_block_probe.py`, labels any reason outside these three as `WARN`.